Describing a quiz, an interactive student activity or a standards-aligned lesson and having it built, with links that are easy to share, is the workflow that the Claude marketplace listing claims for the Brisk Teaching connector. Those three types are named as examples, and the listing adds "and more." It states that Brisk creates the material in the user's own account, and that editing and refining can happen before anything is brought to students, at a time the user chooses.